An outdoor-gear retailer has inherited a catalog in which "Day pack" is a product type and "Day Pack" is a seasonal collection. A developer plans to put both in one list of allowed answers and let Claude Opus 4.6 tag each incoming product.

Structured outputs, the Claude Platform feature that makes Claude's output follow a JSON schema, handles such a list with `enum`. On Claude Mythos Preview and models numbered 5.5 or lower, such as Opus 4.6, the returned capitalization can differ from the schema. Two rules follow: avoid enum values that differ only in capitalization, and compare returned values case-insensitively.

Renaming one value removes the clash:

```json
{ "type": "string", "enum": ["Day pack", "Summer collection"] }
```

A Python check then ignores case:

```python
allowed = ["Day pack", "Summer collection"]
returned = "Day Pack"
match = next(v for v in allowed if v.lower() == returned.lower())
```